# Worked example: testing a multi-select tool argument in the MCP Inspector TUI

A developer has built a stdio Model Context Protocol server with a tool whose `topics` argument has this schema:

```json
{
  "type": "array",
  "items": { "enum": ["news", "sports", "weather"] },
  "minItems": 1,
  "maxItems": 2
}
```

**1. Launch.** She starts the MCP Inspector's terminal interface (the TUI) with the server given ad hoc, meaning directly on the command line:

```bash
npx @modelcontextprotocol/inspector --tui node build/index.js
```

**2. Read the tool list.** With the server connected, she opens the Tools tab (`t`) and looks for portability markers. A red `!` would mean that a schema uses a construct that a shipping client refuses. A yellow `?` would mean a construct that is handled unevenly. For a flagged tool, the details pane lists every finding along with a suggested fix.

**3. Fill in the form.** Enter on the tool opens a form generated from its input schema. Because `topics` combines `type: "array"` with `items.enum`, it is a multi-select. She presses Enter to open it, moves with Up and Down, toggles `news` and `weather` with Space, and presses Enter to save. The limits of 1 and 2 are displayed during editing, and the TUI checks them before sending the call.

**4. Inspect the exchange.** The Protocol tab (`p`) holds the history of JSON-RPC requests, responses and notifications. The Console tab (`o`) shows what the server process wrote to `stderr`. Had this been an SSE or Streamable HTTP server, the Network tab (`n`) would show its HTTP traffic, with Server Card and AI Catalog requests labeled `DISC`.